A developer on a public library's interlibrary-loan tool has a key beginning with `sk-ant-oat01-` and an empty TypeScript file. She needs a process that stays up and executes her Claude agent's shell and file commands on the library's server, but she is unsure where the key belongs.

It goes in two places. For a self-hosted Claude Managed Agents environment, the environment key authenticates the client as `authToken`, and it is also passed to the worker as `environmentKey`. The `EnvironmentWorker` class comes from a helper path rather than the package root:

```typescript
import Anthropic from "@anthropic-ai/sdk";
import { EnvironmentWorker } from "@anthropic-ai/sdk/helpers/beta/environments";

const environmentKey = process.env.ANTHROPIC_ENVIRONMENT_KEY!;
const environmentId = process.env.ANTHROPIC_ENVIRONMENT_ID!;
const client = new Anthropic({ authToken: environmentKey });
const ctrl = new AbortController();
process.once("SIGTERM", () => ctrl.abort());
process.once("SIGINT", () => ctrl.abort());

await new EnvironmentWorker({
  client,
  environmentId,
  environmentKey,
  workdir: "/workspace",
  signal: ctrl.signal
}).run();
```

`.run()` keeps looping until it is cancelled. The TypeScript worker requires Node.js 22+.